**Someone on my team mentioned an Anthropic skill for writing company memos and updates. What is it, and where do I find it?**

That is most likely the internal-comms skill. It lives in Anthropic's GitHub repository anthropics/skills, at the path `skills/internal-comms/SKILL.md`. Skills are folders of instructions, scripts and resources that Claude loads dynamically to improve its performance on specialized tasks, and each skill in that repository has its own folder with a `SKILL.md` file. The internal-comms skill describes itself, in the user's voice, as "A set of resources to help me write all kinds of internal communications, using the formats that my company likes to use." Its subject is therefore writing meant for people inside a company, done in that company's preferred formats.